The owner of a chain of climbing gyms has one promotional video cut in a square version and a tall version. She wants both in a single Facebook and Instagram ad, aimed at a specific group of people, and she wants a sense of how many people it could reach before launching.

Lena, a Claude marketplace plugin by Extuitive, lists these steps under "Build and launch." According to its listing, Lena can create Meta campaigns, ad sets, ads, ad creatives and custom audiences. It can also search targeting and estimate reach, which answers her question about audience size. For the two cuts of her video, the listing says "Multiple aspect ratios of the same creative can be grouped into one ad." An aspect ratio is the width-to-height shape of an image or video, so her square and tall versions can share one ad.